**When the SSH version check doesn't succeed**

Exit status 0, reached inside a time limit, is what Claude Desktop on 3P needs from a corporate launcher's version check on an SSH host, the run where the launcher is called with the Claude Code engine's path and `--version`. A run that fails or takes too long means that the Code session doesn't start. For a run that failed while time remained, the user sees a card that reads `Your organization's launcher on <host> didn't start Claude Code during setup`.